**Spotting repeated and stale deliveries**

An AI security server, the HTTPS service that gives Anthropic verdicts under Inference hooks for Claude Enterprise organizations, has one header for recognizing a delivery and another for judging its age. For an idempotency key, it needs a value unique to the delivery: that is `webhook-id`, which matches `request_id` in the body. For age, it compares its own clock with the signing time and refuses the request if the two differ by over 300 seconds, whether earlier or later. The signing time arrives as Unix seconds written as a decimal string in `webhook-timestamp`.